# Questions and answers about `claude plugin update` in Claude Code

**What does the command do?**
Run from a shell or script, `claude plugin update <plugin> [options]` moves a plugin to the latest version offered by its marketplace.

```bash
claude plugin update formatter@my-marketplace
```

**When does the new version take effect?**
It loads when you start your next session. To pick it up in a session that is already running, enter `/reload-plugins` there.

**Which scopes can it target?**
`-s, --scope <scope>` accepts four values: `user`, `project`, `local`, and `managed`. If you leave the flag off, Claude Code detects the scope, checking local, project, user, then managed. Before v2.1.281 an omitted `--scope` meant `user`, so pass the flag on those versions. `managed` can be updated but not installed to.

**Is it an error when nothing newer exists?**
Normally it isn't. The output is a line such as `formatter is already at the latest version (1.0.0).` and the exit code is `0`. The exception arises when the command retries the plugin's unfinished dependency install and that install fails, which exits `1`. Before v2.1.287 the command didn't retry the install.

**How do I approve one specific install command?**
Some plugins install through a command that their marketplace declares. A `--json` run that displays such a command without running it reports the command's `sha256` inside a `shownCommand` object. Pass that hash to `--accept-command <sha256>` on the next run. The flag stands in for `-y`, which accepts a changed install command without a prompt, and the two can't be used together. `--accept-command` requires Claude Code v2.1.271 or later and has no effect inside a Claude Code session, so run it from your own terminal.